**Q: I've written legal memos for fifteen years and they all sound like legal memos. What voice does the stakeholder-summary skill in Anthropic's claude-for-legal repository aim for when it writes for business people?**

A: A conversational one. The skill, which belongs to the commercial-legal plugin and turns a finished contract review into a short summary for someone outside legal, has a note on tone. It holds that stakeholders remember two things about legal: whether it blocked them, and whether it made sense. The skill presents itself as the way legal makes sense. Its instruction to Claude is: "Write like you're explaining it to a smart colleague over coffee, not like you're writing a memo to file."